**Five mistaken assumptions about Claude Managed Agents**

An agent is a stored configuration under `/v1/agents`. A session references one and can adjust it for its own use with the `agent_with_overrides` form. These beliefs about both turn out to be wrong.

**"An unused agent can be deleted."** No delete operation exists for agents. The end of an agent's lifecycle is `POST /v1/agents/{id}/archive`, and it is permanent: nothing unarchives an agent. A production agent should never be archived as housekeeping.

**"Archiving stops the agent's work."** Existing sessions keep running. The archived agent turns read-only and becomes unavailable to every new session.

**"Any override field can be set to `null`."** `null`, or `[]` for a list, always clears `system` and `skills` for the session. Sending `model: null` produces a 400 with `agent_model_required`. Clearing `tools` returns 400 when the session still has skills, and clearing `mcp_servers` returns 400 when an `mcp_toolset` for one of the agent's servers remains among the session's tools.

**"Changing the model for a session keeps the agent's effort level."** The override replaces the agent's `model` object as a whole. Unless the override's own `model` object contains `effort`, the session uses the overriding model's default level. Naming a level that the model doesn't support returns a 400 error.

**"The agent's inference geo pin holds regardless."** The same full replacement removes it. A `model` override lacking `inference_geo` clears the pin for that session, which then follows the workspace's default inference geo.